**Troubleshooting: Claude Opus 5 is unreliable about late-summer 2026 developments**

**Symptom.** A research tool built on Claude Opus 5 is asked about events from August and September 2026, with no material about them in the prompt, and the answers are thin.

**Cause.** Those months fall after the model's cutoffs. For Claude Opus 5, the training data cutoff is May 2026, and so is the reliable knowledge cutoff, the date through which a model's knowledge is most extensive and reliable. The July 24, 2026 release date is not a knowledge date.

**Fix 1: supply the material.** Claude Opus 5 takes text and images as input and produces text, so recent articles or screenshots can go into the request.

**Fix 2: change models.** Every model in the current lineup has a later reliable knowledge cutoff, and all but one have lower base prices than the $5 input / $25 output per million tokens of Claude Opus 5.

| Model | Knowledge cutoff | Input / output per million tokens |
| :-- | :-- | :-- |
| Claude Opus 5.6 | Oct 2026 | $4 / $20 |
| Claude Sonnet 5.6 | Oct 2026 | $2 / $10 |
| Claude Fable 5.2 | Jun 2026 | $8 / $40 |
| Claude Haiku 5.5 | Jun 2026 | From $0.10 / $0.50 |

Only the two Oct 2026 models cover the months in question. Claude Opus 5.6 is also the suggested migration target, since Claude Opus 5 is Active (legacy) with retirement no sooner than July 24, 2027.

**After switching to Claude Opus 5.6.** The 1M context window and 128K max output carry over. Retest thinking behavior: adaptive thinking, where the model decides how much to think, is always on, and the effort parameter that steers it defaults to `medium` on the Claude API instead of `high`.